**How saas-msa-review handles unknown renewal fields**

The saas-msa-review skill in Anthropic's claude-for-legal repository reviews SaaS agreements and passes renewal data to the renewal-tracker skill. When a register field cannot be determined from the contract or its context, the skill tells Claude to omit that field and to note which fields were missing, so that a person can supply them. It singles out three fields as especially likely to need human input:

```yaml
annual_value:         [integer, if stated]
business_owner:       [email, if known]
clm_id:               [id if available]
```